**Q: I only added one required field to my MCP extension and removed nothing, so that isn't breaking and I can keep the identifier, right?**

It is breaking. SEP-2133, the Model Context Protocol (MCP) extensions proposal created on 2025-01-21, lists adding new required fields as a breaking change, along with removing or renaming fields, changing field types, and altering the semantics of existing behavior. The general test is whether a modification would cause existing compliant implementations to fail or behave incorrectly. Any such change MUST use a new identifier, for example:

```
io.modelcontextprotocol/oauth-client-credentials
io.modelcontextprotocol/oauth-client-credentials-v2
```

The second line is a new identifier for the changed extension. SEP-2133 records the design as accepted; later protocol changes are in the current MCP specification and its changelog.